**HTTPS upstream, so port 443 is implied, right?**

*In the MCP tunnel proxy config I wrote `https://docs.internal/mcp` as a route target. Browsers cope with that fine.*

The proxy for MCP tunnels (research preview on Claude Platform) is stricter than a browser, and that value has two problems. The port is mandatory, and a path isn't allowed: including one is rejected when the config loads, with `invalid upstream (must be scheme://host:port)`. Each upstream must be exactly `scheme://host:port`.

```yaml
routes:
  docs: https://docs.internal:443
  wiki: http://10.0.0.12:8080
```

Notice the shape as well. `routes` is a flat string map (`map[string]string`) from a subdomain or full hostname to an upstream URL, not a list of entries. An `https://` upstream also needs `upstream.tls.ca_file` or `upstream.tls.include_system_cas` set.